Can an agent drop old search results at one conversation size and summarize everything at a different size? Mei, who builds a market-research assistant, assumed both cleanups had to share a single limit.

They do not. In the Claude API, tool-result clearing (`clear_tool_uses_20250919`, which removes old tool output) and compaction (`compact_20260112`, which summarizes the conversation) each accept their own `trigger`. A trigger has the form `{"type": "input_tokens", "value": N}`, where N is the input-token threshold for that edit to fire. The Claude Cookbook's combined demo (March 20, 2026) passes the betas `context-management-2025-06-27` and `compact-2026-01-12` and sets separate thresholds in Python:

```python
clearing_trigger = {"type": "input_tokens", "value": 200_000}
compaction_trigger = {"type": "input_tokens", "value": 180_000}
```

Each dictionary goes under the `"trigger"` key of its edit inside `context_management["edits"]`. Those two numbers were chosen for demonstration, so Mei should set hers from her assistant's own growth pattern.